Priya leads a small backend team and has one afternoon to show her developers what Claude's API can do beyond plain chat. She would like runnable examples for the session.

The `building-blocks` folder of Anthropic's `anthropics/cwc-workshops` GitHub repository fits that afternoon. The repository holds materials from Anthropic-run Code with Claude workshops, and this folder is a code-along of six short programs, one per Claude developer platform feature, in session order:

1. Code execution with the Files API
2. Programmatic tool calling
3. Tool search
4. The advisor tool
5. Effort
6. The memory tool with context editing

Priya should know one limit before planning around it: these are workshop materials, not maintained and not accepting contributions. She gets the folder this way:

```bash
git clone https://github.com/anthropics/cwc-workshops
cd cwc-workshops/building-blocks
```